# Test plan: custom loop and custom browser driver

System under test: a Python agent that uses the Anthropic SDK's beta browser and computer toolsets with our own agentic loop in place of the tool runner, and our own driver operating the browser. TypeScript names appear in parentheses.

**Loop tests**

| ID | Setup | Expected |
| --- | --- | --- |
| L1 | A call has `toolset_name` equal to `computer` | Answered by `tool_result` (`toolResult`) on the instance whose `toolset_name` (`toolsetName`) matches |
| L2 | A computer call fails and another computer call follows in that turn | The later call is skipped and answered with the computer toolset's own skip text |
| L3 | A computer call fails and a browser call follows | The browser call isn't skipped |
| L4 | A browser call fails and another browser call follows | Skipped, using the browser toolset's text |

L2 through L4 mirror the tool runner, which skips only the turn's later calls to the toolset that failed. They pass only if failures are tracked per toolset in each turn.

**Driver tests**

- **D1, state report.** Inspect the output of `_browser_state` (`browserState`) for unique tab IDs, an allowed tab count and one active tab. The API rejects a report that violates these rules. The SDK checks neither of the first two and doesn't always check the third.
- **D2, direct navigation.** A `navigate` to a URL invokes our `url_policy` (`urlPolicy`) first.
- **D3, indirect loads.** Trigger a redirect, a clicked link and a request made by the page. The URL policy sees none of them, so the test asserts that our driver's request interception handles each one.